**Troubleshooting: a Claude Opus 5.5 agent with a Claude Fable 5.1 advisor is slower and costlier than expected**

This entry concerns an advisor pairing on Claude Platform, where an executor model (here Claude Opus 5.5 at `high` effort) does the coding and consults an advisor model (Claude Fable 5.1) mid-task. The reference numbers come from Anthropic's internal agentic-coding benchmark.

**Symptom: tasks take longer.** The consultations are the latency cost. Each task gains about one or two extra frontier-model calls, and every one of them sits on the task's critical path.

**Symptom: fewer consultations arrive than were requested.** A small gap appeared in Anthropic's runs too: the Claude Opus 5.5 executor requested 1.39 consultations per attempt and got 1.35. Consultations can fail. The advisor was turned away under load in 279 attempts, which Anthropic re-ran, and some consults timed out. The earlier pairing with a Claude Opus 5 executor averaged about two consultations per attempt.

**Symptom: the executor's own spend did not fall.** This matches the measurement. With advice, the Claude Opus 5.5 executor cost $1.36 USD per attempt; alone at `high`, it cost $1.38 USD. The consultations added $1.55 USD.

**Likely source of the expectation.** Results from August 2026 looked better on this point. A Claude Opus 5 executor advised by Claude Fable 5.1 spent $1.26 USD less per attempt than Claude Opus 5 alone at default effort, covering about half of the $2.47 USD in consultations. That pairing cost $6.21 USD per attempt and led on accuracy when it was measured. The offset did not carry over to the Claude Opus 5.5 executor.